# Porting note: one EFS registration call across Python, Java, PHP, C# and Go

An organization on Claude Platform registers a customer's own bucket for Enterprise Frontier Safeguards (EFS) through the Admin API endpoint `POST /v1/organizations/external_storage`. This Python SDK version registers an Amazon S3 bucket:

```python
import anthropic

client = anthropic.Anthropic()

storage = client.beta.organization.external_storage.create(
    display_name="Example Co retention",
    user_profile_id="uprof_011CZkZCu8hGbp5mYRQgUmz9",
    provider_config={
        "type": "aws",
        "account_id": "444455556666",
        "bucket_name": "exampleco-claude-retention",
        "region": "us-east-1",
    },
)

print(f"id: {storage.id}")
print(f"status: {storage.status.type}")
```

Two field names change spelling between SDK languages:

| Python | Java | PHP | C# and Go |
|---|---|---|---|
| `user_profile_id` | `userProfileId` | `userProfileID` | `UserProfileID` |
| `provider_config` | `providerConfig` | `providerConfig` | `ProviderConfig` |

Java ends the first name in `Id`, while PHP ends it in `ID`.

Several things stay the same in every language:

- **The user profile belongs in this request.** It holds the customer's user profile ID. You can't add it after registration, and leaving it out means that other customers' data can end up in the bucket.
- **The credential is the storage one.** These calls are the Admin API steps for customer-owned storage. Authenticate with the credential for Amazon S3 or Cloud Storage requests, and don't reuse the credential for customer onboarding calls.
- **Google Cloud Storage uses the same request.** Replace the `aws` provider configuration with the `gcp` one.
- **The customer's files come from the Claude Console.** After registering, get the setup file and its commands for Amazon S3, or the Terraform file and commands for Google Cloud Storage, and pass them to the customer to run. The Amazon S3 setup files can be reviewed first.

During the EFS beta, talk to your Anthropic account team before you attach a customer's bucket.